**Where do system instructions go in Amazon Bedrock's Converse API?**

*Asked by a chatty newcomer:* I've just started calling Claude with Converse on Bedrock and I'm enjoying it so far. Where do I put the system prompt? Also, my bot sometimes needs a fresh instruction ten turns in. Can Converse do that too?

**Answer:** Converse takes system instructions in its top-level `system` parameter, so your system prompt belongs there. For the instruction ten turns in, switch to the InvokeModel API, the other API on Amazon Bedrock's `bedrock-runtime` endpoint. InvokeModel is how you add system instructions mid-conversation on Bedrock. Check your model first, because mid-conversation system messages work on select Claude models only and are unavailable on Claude Sonnet 5.